**If I adopt Agent Skills, do they replace my agent's system prompt and MCP servers?**

They sit alongside both. In the Agent Skills architecture, an agent's configuration combines three things:

1. the core system prompt
2. the equipped Skills, for example bigquery, docx, nda-review, pdf, pptx and xlsx
3. the equipped MCP servers

The last two point to different places. The equipped MCP servers connect to remote MCP servers elsewhere on the internet. The contents of the Skill directories live in the file system of the agent's virtual machine, where Claude reads them with bash. Skills do add a little to the system prompt: each one's `name` and `description` are included at startup, at roughly 100 tokens per Skill.